Claude Platform on AWS stands apart from the other AWS options as the one that lists OpenTelemetry tracing for Managed Agents, alongside the Messages API. Amazon Bedrock and Amazon Bedrock (bedrock-runtime) list OpenTelemetry for the Messages API alone. In each case the listed APIs are Available on all models. OpenTelemetry is a vendor-neutral standard under which a request is stored as a trace, and each step in it, such as a tool use, as a span.